**Q: Claude Code read a documentation site that I never allowed, with no permission prompt. How is that possible, and can I force it to ask?**

There are two possible reasons. Claude Code skips the prompt for WebFetch, its web page lookup tool, on a built-in set of preapproved documentation domains. It also skips the prompt in the `auto` and `bypassPermissions` permission modes.

To require the prompt anyway, add an `ask` rule for the domain to a settings file:

```json
{
  "permissions": {
    "ask": ["WebFetch(domain:example.com)"]
  }
}
```

The preapproval doesn't carry over to the shell. Sandboxed Bash commands don't inherit the preapproved set of domains.